Basic Docs, a plugin on the Claude marketplace, lists seven items under what it includes. The first is a connection named Basicdocs, which connects to `mcp.basicdocs.app`. The other six are components named `basicdocs-digital-nomad-visa`, `basicdocs-documents`, `basicdocs-forms`, `basicdocs-freelancer-us`, `basicdocs-merge-pdf` and `basicdocs-moving`. They cover digital nomad visas, documents such as invoices and résumés, government forms, IRS forms for freelancers paid by US clients, merging PDFs, and first steps after a move.